Messages that still need an answer are not hidden when GoHighLevel conversations are marked read or unread, starred or unstarred through MakeBox's Conversations & SMS for GoHighLevel plugin. The marking can apply to one conversation or to many, and it happens only once approved. A request such as "mark as read" is handled by the plugin's `tidy-inbox` skill.